Status Report is Mode 3 of the integration-management skill in Anthropic's claude-for-legal corporate-legal plugin.

```
/corporate-legal:integration-management --report [--deal [code]]
```

It reads the current state of the post-closing integration tracker and produces a report containing an executive summary, Required Consents, contract assignment by tier, the legal-owned workplan (overdue, due this week, completed since last report), blockers and decisions needed, and key dates coming up. The executive summary is a 2-3 sentence paragraph on overall status, biggest risk and key win since the last report.